**Q: Give me the short version of data handling on Claude Platform on AWS: which policy, and which special arrangements?**

The policy is the same data retention policy that governs the first-party Claude API. Two arrangements are available on top of it:

- **Zero data retention (ZDR):** Prompts and responses aren't stored at rest after the API response is returned, except where needed to comply with law or combat misuse. It is available on request through your Anthropic account representative.
- **HIPAA readiness:** Data can be retained with safeguards that protect PHI (protected health information). It is subject to the requirements documented for HIPAA readiness on Claude Platform on AWS.

The two arrangements cover different feature sets, so check eligibility for each feature that you use.